# Worked Example: Which Claude Models Were Trained Past March 2026?

A writer wants to ask Claude about an industry event held in March 2026 and would like to know which models have training data extending beyond that month. The date where a model's training data ends is its knowledge cutoff, and the exercise is to place March 2026 against each one. The writer is weighing eight models.

**Step 1: the January 2026 group.** Claude Opus 4.7 and Claude Opus 4.8 were each trained on data up until January 2026. So were Claude Sonnet 5 and Claude Fable 5. March comes two months after that cutoff, so all four models may be unaware of the event and may describe it inaccurately.

**Step 2: Claude Opus 5.** Its cutoff is May 2026, which is later than March. The shared version number can mislead here: Claude Opus 5 has four more months of data than Claude Sonnet 5 or Claude Fable 5.

**Step 3: the 5.5 models.** June 2026 is the cutoff for Claude Haiku 5.5, Claude Sonnet 5.5 and Claude Opus 5.5 alike, and it also comes after March.

**Result.** Four of the eight models were trained on data running past March 2026: Claude Opus 5, Claude Haiku 5.5, Claude Sonnet 5.5 and Claude Opus 5.5. Had the event taken place in July 2026 instead, it would fall after the cutoff of all eight.